**Does a 404 from the Claude Tag API mean somebody deleted the Bundle?**

Not necessarily. Claude Tag manages some Bundles for itself, and the Claude Tag API, which is in beta for Claude Enterprise organizations, returns `404` for requests about them even though they exist. The API also leaves them out when it lists Bundles, so a missing list entry doesn't confirm a deletion either. One example is a channel's own Bundle: Claude Tag creates it for a channel, and people change it in claude.ai. If the Bundle you're after is of that kind, make the edit in claude.ai, and avoid having your tooling record the `404` as a deletion without further checking.